A product manager at a travel-booking startup keeps a list of platform changes for her engineers. One of them asks her whether the company can encrypt data stored on the Claude Platform with a key of its own, and whether that option has been released or is still to come.

It has been released. Anthropic's Claude changelog announced that customer-managed encryption keys, abbreviated CMEK, became generally available on the Claude Platform. With CMEK, an organization encrypts certain stored data with a key that it controls. Two qualifiers in the announcement belong on her list. The feature is for eligible Claude Platform organizations, and it applies to certain stored data, so she should not write that it covers everything the platform stores. Her next step, if the team wants the feature, is to ask the company's Anthropic account team for access.